Which credential fields a Sign in with Claude app sends to `auth.claude.com` depends on what the app holds. With a client secret, one field, `client_secret`, replaces two. With a client assertion (a short-lived JSON Web Token issued by an identity provider), those two fields are sent: `client_assertion_type` and `client_assertion`. An app that has no assertion and simply leaves both fields out is a public client. These rules belong to a Claude Platform Beta Service and can change during the beta.